Lifecycle rules on an Enterprise Frontier Safeguards (EFS, beta) customer-owned Amazon S3 bucket have a single supported way to change: setting `ReviewExpiryDays`. Don't add a rule of your own that expires or archives objects, and don't turn on S3 Object Lock. Either change makes the bucket fail **Test setup**, the check that a bucket must pass to leave **Needs setup**, and also fail the check that Anthropic runs once a day.